The finance lead at a software company is reviewing AI spending and wonders whether the price per token is the right number for comparing models. Doppel, which builds defenses against phishing and other social engineering, uses a different measure: it weighs model cost by results and looks at cost per task completed, not cost per token. Its reason comes from an October 2026 deep-pivoting test, in which two models worked the same alerts and followed attacker clues to related sites. Claude Opus cost about twice as much per run as Claude Sonnet, yet it found about three times as many distinct domains, so each one cost about 30% less. In that test the more capable model was the cheaper one per result. Doppel's method sets the spend against the outcomes delivered, which here were domains found.